A browser task can reach a point where a site wants a two-step verification code, and that code may be sitting in the user's email or another connected app. The code can be retrieved from that app and filled in on the user's behalf, with the user's OK required before the fill happens. Anthropic's December 18, 2026 changelog calls this capability having Claude find verification codes.